Summary-indexed retrieval is Level 2 of the Claude Cookbook guide to retrieval augmented generation (RAG), published July 2, 2024. It works in three steps. The query embedding is used to search the vector database for the top k most similar documents. Each retrieved document then contributes its chunk heading, its summary and its full text to the context given to the large language model (LLM). Finally, the LLM generates an answer to the user's query from this enriched context.